**Does `defaultModel` need the exact provider ID?**

*Our provider lists Sonnet with prefixes like `global.` and `eu.`. What goes in `defaultModel` for Claude Desktop on third-party (3P)?*

A plain Claude model ID works. In `defaultModel`, the key (Claude Desktop 20.24353.0 or later) that chooses the default model when no `inferenceModels` list is set, `claude-sonnet-5` also matches your provider's ID for that model when it carries a date or a prefix. That matching includes the `global.` prefix. If you want sessions to start in a single geography, enter the provider's full ID instead:

```json
{
  "defaultModel": "eu.anthropic.claude-sonnet-5"
}
```